Not every platform wants the `agent-memory-2026-07-22` header for Claude Managed Agents memory stores (beta collections of documents that outlast a session). On one of them you leave it out and send `managed-agents-2026-04-01` on memory store requests instead. The same platform gives the agent service-run memory tools in place of a sandbox directory, and its setup steps are found in AWS's documentation. That platform is Amazon Bedrock.